Three replicas of a background worker at a ski resort's lift-pass service all call the same Anthropic endpoints to check that a record of access events hasn't been altered. A developer proposes pointing them at the team's common HTTP cache so that only one request leaves the network.

Those endpoints belong to the Access Transparency transparency log, a beta feature for eligible customers that is read through the Compliance API under `/v1/compliance/transparency_log/`. Its responses may be cached only by the client that made the request, so the common cache has to stay out of the path. The headers say so on every response: `Cache-Control` always includes `private`, and `Vary: x-api-key` is present.

Each replica should call `https://api.anthropic.com` with no shared cache in between. A replica can still keep its own copies of the responses that never change, which are full tiles and full entry bundles.